Six of the seven C# packages in the Claude API SDK cross from MIT to Apache 2.0 at their own version 1.0.0. They are `Anthropic.Mcp`, `Anthropic.GoogleCloud`, `Anthropic.Aws`, `Anthropic.Foundry`, `Anthropic.Vertex`, and `Anthropic.Bedrock`. The seventh has a different threshold, 13.0.0, which is also its first version to use API version `2026-10-21`; that package is `Anthropic`. Releases below these numbers keep the MIT License, so a license record should be updated per package as each one is upgraded.